A trainer who wants participants to fill in a copy that arrives by email or is posted for them should pick the HTML file, and one who wants something to print should pick the PDF. These are the two download options for the learner workbook in the AI Fluency for pK-12 Train the Trainer course on Claude Academy.